**Pick `url` or `base64` for a given image**

`url` and `base64` can each deliver the same picture to the Claude Messages API, the first by address and the second as encoded data. They are alternatives. A demonstration may make two separate requests to show both forms, but application code should send only one. In this Python fragment, `image_url` is a JPEG's address, `image_data` is its base64 string, and one of the two sources goes into the image block:

```python
by_address = {"type": "url", "url": image_url}
by_data = {"type": "base64", "media_type": "image/jpeg", "data": image_data}

image_block = {"type": "image", "source": by_address}
```